# How to Read the "Common Use Cases" Table in zoom-general

The `zoom-general` skill belongs to the partner-built Zoom plugin for Claude in Anthropic's knowledge-work-plugins GitHub repository. Its "Common Use Cases" table has three columns: Use Case, Description and Skills Needed. These steps turn a row into a list of plugin skills.

1. **Match the description to the project.** A team that wants a CRM dialer with call logging fits the Zoom Phone Smart Embed CRM Integration row, which builds those flows using Smart Embed plus Phone APIs.

2. **Collect every skill joined by a plus sign.** The phone row needs `phone`, `zoom-oauth` and `zoom-webhooks`. The Virtual Agent Knowledge Base Sync Pipeline, which syncs external knowledge content into Zoom Virtual Agent through web sync or custom API connectors, needs `virtual-agent`, `zoom-rest-api` and `zoom-oauth`.

3. **Separate out what is marked optional.** The Scribe Transcription Pipeline transcribes uploaded files or S3 archives with Zoom AI Services Scribe, in fast mode or in batch jobs. Only `scribe` is required, while `zoom-rest-api` and `zoom-webhooks` are both labeled optional.

4. **Take the skills from the column, not from words in the description.** The Rivet Event-Driven API Orchestrator is a Node.js backend that combines webhooks and API actions through Rivet module clients. Its listed skills are `rivet-sdk`, `zoom-oauth` and `zoom-rest-api`, without `zoom-webhooks`.

5. **Follow the link.** Each use case name links to a use-case or reference file for that scenario, such as `use-cases/zoom-phone-smart-embed-crm.md` or `use-cases/rivet-event-driven-api-orchestrator.md`.